**Our pods run on Kubernetes, so I pointed the Claude federation issuer at the cluster's issuer URL. Exchanges of Idira SWA tokens fail with `jwt_kid_not_in_jwks`. Isn't the cluster the issuer?**

Not in this setup. Idira Secure Workload Access (SWA) issues the JWT-SVID, the short-lived token holding your workload's SPIFFE ID, even when the workload is a pod. The issuer used by your Workload Identity Federation rule therefore needs the SWA trust domain's issuer URL, and the Kubernetes cluster's URL is the wrong one. That is the first thing to check whenever the Claude API exchange reports `jwt_kid_not_in_jwks`. If the SWA URL is already in place, turn next to key rotation and caching.